# Decision guide: retry or reconfigure after a Claude Tag start error

Claude Tag, which lets people mention Claude in Slack, posts a session start error in the thread when a session fails before any work begins. Some of these errors are transient and disappear on a retry, while the others point to capacity or environment configuration. The wording of the message tells an admin which path to take.

**Retry, and change nothing yet**

- "Something went wrong starting a session. Try again in a moment." is the catch-all for start failures that have no more specific message. Its cause varies but is usually transient. Mention Claude again in the same thread before touching any configuration, since that usually clears it. If a more specific message comes back, follow that one.
- "That message didn't get through to Claude." means requests arrived faster than Claude accepts them at that moment. Pause for a few seconds, then mention Claude again.
- "Claude is having trouble starting sessions right now. Try again in a minute." signals a brief outage of the service that runs sessions. A retry is the fix.

**Look at access**

- A message that names a specific repository as unavailable or not configured means the repository isn't granted for that channel. At `claude.ai/admin-settings/claude-tag`, open the channel from the **Channels** tab under **Claude's access** and check whether the repository appears in its **Claude's access** table.
- "You don't have permission to start a session here." means a permission check blocked the start. Read the full text, because it names the failed check whenever Claude knows which one it was.